Claude doesn't act on a Slack DM from someone without a Claude account, and the organization pays nothing, if any one requirement fails. That happens when the sender is a Slack guest, the workspace isn't paired to the organization, the restriction on who can use Claude is on (default off), or **Allow direct messages** is off (default on). It also happens when Claude Tag is off for the workspace. The switch that must be on is **Enable Claude Tag in this workspace**, or **Respond in all channels** on the **Slack** page for a workspace following it, or **Respond in channels** if the page has that single switch.